**Q: When quote-build has several different hour figures for the same operation, which one wins?**

The highest rung that exists becomes the operation's basis. The `quote-build` skill in Anthropic's Claude for Manufacturing plugin uses an hours ladder, which ranks sources of machine hours in four rungs, best first. Rung 1 is a routing, rung 2 is closed-job actuals, rung 3 is geometry-derived hours, and rung 4 is first principles. The ranking is applied per operation. Lower-ranked figures are not discarded: every other rung that exists for the operation is shown beside the basis on the internal sheet as a cross-check. An operation with a qualifying routing and qualifying actuals, for example, takes the routing as its basis and shows the actuals next to it.